**Eight tools for enterprise context in Claude**

Eight tools make up one enterprise connector in the Claude marketplace. Two carry the names of email services: `gmail_search` and `outlook_search`. Three more are `search`, `code_search` and `employee_search`. The set is completed by `read_document`, `meeting_lookup` and `chat`. The connector that supplies these eight tools to Claude is Glean, whose listing describes searching connected data sources, finding employees, reading documents, accessing email and looking up meeting details.